Creating the certificate authority (CA) yourself is not enough to keep its key away from an MCP tunnel deployment in Claude Enterprise. Two of the three certificate options, the setup token and "your own CA," place the CA key in the deployment. A requirement that the key stay out rules out both. What remains is to use your own certificates and also issue the proxy's certificate yourself, which is the "your own server certificate" option.